**Refused writes that would lose secrets**

Secrets held only in memory disappear as soon as an MCP Inspector CLI run ends. To avoid that loss, the CLI turns down two kinds of catalog write: one that passes environment values with `-e`, as `servers/add` and `servers/edit` can, and one that renames an entry with `--rename`. The condition that triggers these refusals is an in-memory secret store, the secret store being the place where the Inspector keeps `env` values and client secrets.